Contacting the Anthropic account team is how an eligible organization gains the ability to have certain stored Claude data encrypted with a key of its own. No organization is required to take this step, because the feature is optional. The capability that the account team is asked to turn on is customer-managed encryption keys, or CMEK.